**A Claude Tag prompt for review comments and CI failures**

Claude Tag takes Slack messages addressed to `@Claude`, and this one has it act on feedback to a GitHub pull request it opened, in a repository an admin granted to the channel:

```text
@Claude watch your PR #562 in acme/data-pipeline. When CI fails, fix it and push. When a review comment arrives, address it and push. Post here after each push saying what changed and why. Done means CI is green and every comment is addressed. I do the approving and merging.
```

The final sentence only declares intent. What actually prevents Claude from merging is a branch protection rule on the repository.